**`requires_action` on a session with a budget-paused thread**

`requires_action` is reported at the session level in a Claude Managed Agents (beta) multiagent session when one thread is waiting on the client, even if another thread is paused at `budget_reached`. A pending ask outranks the spend cap. The request still needs an answer, and the budget does not block it, because the answer is a settle event: one that resolves work already in progress, such as `user.tool_confirmation` or `user.tool_result`.